**If everyone in the company shares the "Ask Your Org" project in Claude, could a coworker's search surface files that only I can open?**

No. Claude enterprise search, available on Team and Enterprise plans, is permission-aware. Although the project is organization-wide, each user enables connectors by authenticating with their own credentials. A person's results come only from data they have permission to access in the original systems, so a file your coworker can't open in Google Drive or SharePoint won't appear in their results. All data access also follows the security controls and policies your organization already has in place.